To tell why a request skipped Inference hooks inspection in a Claude Enterprise organization, read the reason on its Activity Feed record. Such records exist only while **Enforce verdicts** is on with **Mode** at **Allow the request**; failures under **Shadow mode** or **Block the request** are not logged one by one. A timeout at the AI security server shows as `endpoint_timeout`. Other trouble calling that server shows as `endpoint_error`, and a fault on Anthropic's side shows as `internal_error`.